`--federation-rule`, `--organization-id`, `--service-account-id` and `--identity-token-file` are flags of the `ant` CLI for Claude Platform. They supply Workload Identity Federation settings on the command line: the federation rule, the organization, the service account and the file holding the identity token. They are an alternative to the federation environment variables, such as `ANTHROPIC_FEDERATION_RULE_ID`, which the CLI reads too. The Anthropic SDK offers its own alternative by accepting these settings as explicit constructor arguments.